An engineer at a travel agency is writing a filter for staff conversations with Claude. Her first parser treats every `user` message as a string typed by a person, and it breaks on conversations that involve tools.

Her filter is an AI security server for Inference hooks, the Claude Enterprise feature in which Anthropic sends governed requests to an HTTPS endpoint for an allow or deny verdict. Each entry in the request's `messages` array has a `role` of `user` or `assistant`. Tool results appear under `user`, matching the public Messages API content model. An entry's `content` is an array of blocks discriminated by `type`: `text`, `tool_use`, `tool_result`, and `attachment`. A `text` block carries its words in a `text` field. This Python function collects just those blocks:

```python
def text_blocks(frame):
    for message in frame["messages"]:
        for block in message["content"]:
            if block["type"] == "text":
                yield message["role"], block["text"]
```